**Q: I thought `$.state` in a Claude Code mod lasted until I quit. But I ran `/clear` and my value was gone. Bug?**

No, that is its normal lifetime. A value that a mod keeps in `$.state` lasts until the session ends, and it also ends when the user runs `/clear`, `/resume`, or `/branch`.

What `$.state` does survive is a reload of the mod's module, unlike a module-level variable. Its intended use is for values that your drawing depends on and that shouldn't reset when the module reloads. Data the user expects to find next time, such as settings or history, belongs in `$.store` instead.